A "Permission denied" issue with PulseAudio and the Zoom Video SDK on Linux has a two-part fix in the Zoom plugin's troubleshooting guide, found in the anthropics/knowledge-work-plugins repository. First, the current user is added to the `audio` group:

```bash
sudo usermod -aG audio $USER
```

After running that command, the user must log out and log in again.